**Using a Foundry resource name and key to list Claude files**

Two values are filled in to list files when Claude is used through Microsoft Foundry: the resource name, which becomes the first part of the hostname, and the API key. The key is sent in a header called `api-key`, whereas the call to `api.anthropic.com` uses `Authorization: Bearer`. The path gains an `/anthropic` prefix before `/v1/files`. Put together, they make the List Files request for Microsoft Foundry:

```bash
curl https://$ANTHROPIC_FOUNDRY_RESOURCE.services.ai.azure.com/anthropic/v1/files \
    -H 'anthropic-version: 2026-10-21' \
    -H "api-key: $ANTHROPIC_FOUNDRY_API_KEY"
```